**Getting the complete final answer from the last message**

The agent's whole answer appeared twice in the stream captured by the Claude Cookbook's "Hosting your agent" notebook, published May 22, 2026. It came first as the streamed reply and then again, in full, inside the summary message that the Python Claude Agent SDK sends when a run ends. For that plain-text reply, the summary's `structured_output` field held `null`. The repeated copy of the answer was in the `result` field of the `ResultMessage`.